At a logistics software firm, Gift Kariuki holds the Admin role in the Claude Console. He opened the Claude Code page at platform.claude.com/claude-code expecting developers to keep most of what Claude Code proposed, but the share of accepted suggestions came in well below his guess. His first thought was to cut back on the tool.

That figure is the suggestion accept rate in Claude Code usage analytics, meaning the percentage of Claude Code suggestions a team accepts. When the rate falls short of expectations, the recommended response to consider is more training for the team on effective prompting techniques. Gift schedules a workshop on writing prompts for Claude Code and plans to check the rate again afterward. In the Console, these analytics are open to the Admin, Billing, and Developer roles.